Rows of dashes and lines of capital letters are how Marisol, a grant writer at a wildlife charity, has been dividing her prompts to Claude. One prompt holds the funder's guidelines, last year's application and her request. The dashes show that something changes, but they do not enclose anything.

XML tags do that job. A pair made of an opening tag and a closing tag works as a container: it delimits one portion of the prompt and keeps it separate from the others, which helps Claude understand how the prompt is structured. Marisol wraps each content section in its own pair:

```
Draft this year's application using the guidelines and last year's text.

<funder_guidelines>
...
</funder_guidelines>

<previous_application>
...
</previous_application>
```

Each portion of her prompt has a clear opening and closing delimiter, so Claude can see that it holds two documents plus one request.